**Retiring an MCP working group by proposal**

Retirement by proposal is one of the ways a working group in the Model Context Protocol (MCP) project comes to an end. The group's Lead, who is its operational leader, or a Core Maintainer proposes retirement and gives a rationale. A Core Maintainer or Lead Maintainer then has to approve, and with that approval the working group is retired.